**Quality bar in Claude API cost optimization**

A quality bar is the pass rate that a Claude API agent must keep while its cost per task is reduced. It is fixed from the baseline eval, which measures the agent before optimization. The Claude Cookbook's insurance-claims example holds the bar at near-100% accuracy, meaning all 10 eval cases correct, because a mislabeled claim costs more than the inference savings. Savings still matter at that bar: at a million claims a year, each cent removed from cost per task saves about $10K annually.